# Joining a Session and Receiving Callbacks in the Zoom Video SDK for Windows

The Zoom Video SDK for Windows is a C++ library, with a C++/CLI wrapper for .NET applications. Starting a session takes little code. The video-sdk/windows skill in the partner-built Zoom plugin for Claude, kept in the anthropics/knowledge-work-plugins repository, gives a C# quick start in which a `ZoomSDKManager` is constructed, initialized and told to join. Its string arguments are placeholders:

```csharp
using ZoomVideoSDK;

var sdkManager = new ZoomSDKManager();
sdkManager.Initialize();
sdkManager.JoinSession("my-session", "jwt-token", "User Name", "");
```

After the join call, the SDK reports events through callbacks, and two properties of those callbacks shape how an application is written.

The first concerns delivery. Callbacks like `onSessionJoin()` and `onError()` travel as Windows messages, and the skill states that all Windows applications using the SDK must process those messages. The loop that does so is called a message pump. If it is absent, `joinSession()` looks successful, yet no callback ever fires. The skill calls this the #1 issue behind session joins that hang.

The second concerns threads. According to the skill, callbacks run on SDK threads and not on the application's main thread. Four rules follow. Heavy operations do not belong inside a callback. The `cleanup()` method must not be called from within one. Data bound for the UI thread should move through thread-safe queues. Access to shared state should be protected with mutexes.